The thread helper in Anthropic's SDKs, created with `client.beta.messages.thread(...)` in Python (`anthropic` 2.2.0 or later) and TypeScript (`@anthropic-ai/sdk` 1.2.0 or later), runs a message thread for the application. A message thread is a beta feature of the Claude Messages API that keeps a conversation on the server for a short time, so later requests send only new messages. The helper adds the `message-threads-2026-08-12` beta header and creates the thread on the first turn. It is preferred over setting the `thread` request field by hand.